When the end-user behind a user profile should enroll in a program, the Claude API can create a link for that purpose through Create Action URL (`POST /v1/user_profiles/{user_profile_id}/action_urls`). The request body below asks for it:

```json
{
  "action": {
    "type": "enroll_end_user"
  }
}
```

The inner object, identified by the type value `enroll_end_user`, is named `UserProfileEnrollEndUserAction`, and it is the action type listed for this endpoint.